An engineer at a vending-machine operator searches his logs for one Anthropic identifier and expects it to cover both the S3 bucket and the encryption key behind his restocking assistant. Each resource has its own marker.

With Enterprise Frontier Safeguards (beta) on Claude Platform on AWS, the record of who reaches them is his own AWS CloudTrail. For the bucket, he examines `AssumeRole` calls into the IAM roles that his setup created. All of them should originate from the Anthropic AWS account named in his setup file, which is `804820989669` in the Claude Console's setup files. For the customer-managed key, his own key in AWS KMS, any call from outside his team should carry `userIdentity.invokedBy` with the value `aws-external-anthropic.amazonaws.com`.

A caller matching neither his team nor these markers is something to report to his Anthropic account team.